The pull request process for the GitHub repository anthropics/k12-teacher-skills is set out in its CONTRIBUTING.md as six steps:

1. Fork the repository and create a branch from `main`.
2. Make the changes.
3. Add or update tests as appropriate.
4. Update documentation if the change affects public APIs or user-facing behavior.
5. Run the test suite and confirm all tests pass.
6. Open a pull request with a clear description of the change and its motivation.